Network settings for a Claude Managed Agents cloud environment are nested inside its cloud configuration in Go. They go in `Networking`, a field of `anthropic.BetaCloudConfigParams`. A pointer to that struct is what marks the environment as cloud-based, once it is placed in the config union. In this Anthropic Go SDK example, `networking` is an `anthropic.BetaCloudConfigParamsNetworkingUnion`.

```go
params := anthropic.BetaEnvironmentNewParams{
    Name: "my-dev-env",
    Config: anthropic.BetaEnvironmentNewParamsConfigUnion{
        OfCloud: &anthropic.BetaCloudConfigParams{Networking: networking},
    },
}
```

The variant doing the selecting is `OfCloud`.